Lucas is writing provisioning code for a logistics company, and he keeps a spreadsheet of every external token provider his team has registered with Anthropic. He wants to record something more dependable than the label someone typed, and to confirm each registration actually succeeded.

Create Federation Issuer, the beta Claude API endpoint at `POST /v1/organizations/federation_issuers`, gives him both. It registers an OIDC issuer trusted for workload identity federation, and a successful call answers with HTTP 200 and an object whose `type` is `federation_issuer`. The object's `id` is a tagged ID beginning with `fdis_`. An excerpt of the response:

```json
{
  "id": "fdis_01SDCCSbTxrXDpWc1phhtcfK",
  "type": "federation_issuer"
}
```

Lucas can check for status 200 and store `id`. His call must carry an OAuth access token with the `org:admin` scope, as Admin API keys are not accepted.